Dmitri, a platform engineer, distributes one settings file to a fleet of machines so that Claude reads both kinds of instruction file. It works on freshly updated laptops and has no effect on those running Claude Code v2.1.280.

The cause is the plugin ID. Before Claude Code v2.1.285, the built-in plugin that reads `AGENTS.md` had the ID `agents-md@builtin`, and an entry under `cc-plugin-agents-md@builtin` was ignored. Version v2.1.285 and later reads an entry under either ID. When earlier versions also read the file, the older ID is the one to use:

```json
{
  "pluginConfigs": {
    "agents-md@builtin": {
      "options": { "instructionFiles": "claude-md-and-agents-md" }
    }
  }
}
```

Dmitri keeps the entry in managed settings; `~/.claude/settings.json` and a `--settings` file also work, while project and local settings files don't.